The effort selector in the Claude app sets how much thinking Claude applies to a response. It is offered for Claude Fable 5.2, Haiku 5.5, Sonnet 5.5, Opus 5.5, Fable 5.1, Opus 5, Sonnet 5, Fable 5, Opus 4.7, Opus 4.6 and Sonnet 4.6. Using it takes three steps: click the model name next to the send button, click "Effort", and choose a level. Every model has a recommended level, which the menu marks as "Default".